Long-running, team-based work becomes possible, Anthropic argues, as AI moves from single player (one person and one assistant) to multiplayer (Claude in a channel alongside many people at once), as it does in Claude Tag. For that work, Claude's tool access has to be wide enough to be useful while staying bounded enough for security at enterprise scale. Anthropic says this balance is ensured by giving Claude its own accounts, set up by an admin, an access model it calls agent identity.